**A payment problem broke our Claude API calls last night. I went looking for something like a billing exception in the Ruby SDK and found nothing. Did I miss it?**

You didn't. A 402 `billing_error` has no dedicated class in the Ruby, Java or PHP SDK. Catch the general class for error responses and compare the status yourself:

```ruby
rescue Anthropic::Errors::APIStatusError => e
  raise unless e.status == 402
  # billing or payment issue
```

Java uses `AnthropicServiceException` and its `statusCode()` method, while PHP uses `APIStatusException` and its `status`. These classes are broad, so place them after handlers for narrower classes such as the 429 one. To resolve the 402 itself, check your payment details in the Claude Console, or in AWS Marketplace on Claude Platform on AWS.